**Choosing an MCP server type for a Claude Code plugin**

A plugin author who connects Claude Code to a Model Context Protocol (MCP) server has to pick a server type. For a local tool, a custom server or an NPM package, the recommended type is stdio. A cloud service, or one that authenticates with OAuth, fits SSE (Server-Sent Events). Token-based auth and stateless interactions fit HTTP. These recommendations come from `server-types.md`, a reference file shipped with the mcp-integration skill of the plugin-dev plugin in Anthropic's claude-plugins-official repository on GitHub.